**Number formats in the lbo-model skill**

The lbo-model skill, part of the model-builder agent plugin in Anthropic's anthropics/financial-services GitHub repository, fills in leveraged buyout (LBO) model templates in Excel. It sets a number format for each kind of figure:

```
Currency                 $#,##0;($#,##0);"-"   or   $#,##0.0
Percentages              0.0%
Multiples                0.0"x"
MOIC / detailed ratios   0.00"x"
```

Which of the two currency formats applies depends on the template. Percentages and multiples carry one decimal. MOIC, meaning total proceeds divided by total investment, carries two decimals for precision, and so do detailed ratios. All numeric cells are right-aligned.